Two consecutive days of pages signaled trouble by October 2025, and the first response was a bigger machine with twice the cores. Responsibility was unclear at the time, by Sachin Malhotra's account, because nobody wanted to take on one more piece of infrastructure and the continuous integration (CI) team was occupied with bigger matters. The strained system was Anthropic's test impact analysis service, the one that decides which tests run on a change.